Priya runs the on-call rotation for a payments team, and she wants to see an AI assistant work through a live incident before she suggests it to her engineers. She needs to know when to block time on the team calendar.

Anthropic scheduled a webinar for this, "Claude Tag on-call: A new teammate in your incident channel", for Oct 15, 2026, from 10:00 to 10:45 AM PT. Claude Tag is Claude in Slack as a teammate, with people approving every action. The 45-minute session was planned to open on an incident in a Slack channel, then rewind to show how Claude did each step, and finish with a walkthrough of setup from settings. Priya would hold 10:00 to 10:45 AM Pacific Time on that date and convert it for teammates in other time zones.